# Two dashboards side by side in Claude for Manufacturing

A plant that uses Claude for Manufacturing, a plugin in the `anthropics/claude-plugins-official` repository, can end up with two kinds of dashboard. One belongs to the plugin. The other is a genuine command-center page that some plants already keep in SharePoint or a BI tool. The plugin's guidance file, `shared/command-center.md`, treats them differently.

| | The plugin's live dashboard | The plant's SharePoint or BI dashboard |
|---|---|---|
| Where it lives | The user's own Claude account, in the Claude artifact store | SharePoint or the BI tool |
| Does the plugin write to it? | Yes: published on the first run, then updated in place at the same URL | No |
| How content arrives | A skill publishes it, per `live-dashboard.md` | The plugin produces the page content and the person pastes it |

The live dashboards, which exist for Operations and Quality, are the plugin's own pages. They sit beside a SharePoint or BI dashboard and never write into one. Publishing them is compatible with the plugin's rule that Microsoft 365 is read-only by default, because the artifact store is neither M365 nor a system of record.

The existence of a real dashboard at the plant therefore changes nothing about what a skill may do. A person remains the step between the plugin's output and the plant's page.

The guidance leaves one route open. If a write path into the plant's SharePoint or BI dashboard is ever genuinely wanted, it is handled as a `custom-connector` conversation, and the write carries an approval gate. A skill does not assume such a path on its own.